The Files API, which uploads files ahead of time and identifies them by file ID, is the primary way to move data into and out of the environment used by the Anthropic API's code execution tool. The reason lies in that environment's design: Claude's Python code runs in Docker containers that have no network access.